**Q: Our users sit staring at nothing while our Claude-based agent works through a string of tool calls. I heard there's a beta that lets us show them what's going on in the meantime. True?**

That's true. In a Claude API beta, setting `thinking.display` to `updates` returns the short progress notes that Claude writes between tool calls. Your application can show those notes so that users have something to read while the agent works. Anthropic calls the feature progress notes from thinking and announced it in the Claude changelog on September 1, 2026, together with two other betas for long conversations. Its header is `thinking-display-updates-2026-08-18`.